The Claude Files API is not available on Amazon Bedrock or on Google Vertex AI. The feature lets a developer upload a file once and reference it by `file_id` in Messages API content blocks. An application that reaches Claude through either of those two platforms cannot rely on that workflow, so the platform should be checked before a design depends on it.